**A deleted session is back and won't go away**

After restoring a self-hosted Claude Managed Agents database, you delete a session that had reappeared, and the server refuses because the session is `running`. Archiving fails for the same reason, and may also fail on an `idle` session with a queued message. Interrupting is risky: the agent can respond to a queued message once more. Instead, pause its agent and try again once it reports `paused`. Forced stops get repeated in this phase too. If the pre-restore agent list was read and this agent was neither noted nor archived, unpause it when all archives and deletes are finished.